On his first week at a logistics startup, an operations engineer is handed a fresh laptop and told to push out a new agent and a background job from the terminal. The command-line tool his team relies on isn't on the machine yet.

The blaxel-cli skill, part of the Blaxel plugin in the Claude plugin marketplace, addresses both problems. According to its listing, the skill manages Blaxel resources from the command line using the bl CLI, which is Blaxel's command-line interface. It deploys four kinds of things: agents, sandboxes, jobs and MCP servers. It also installs the Blaxel CLI if it is not present, so a missing tool on the new laptop is something the skill itself covers. The engineer gets the skill by choosing Add to Claude on the Blaxel listing, which also includes a second skill, blaxel-sdk.